**Looking for a log of doc edits and comments**

An administrator searching compliance logs for the edits or comments made within a Claude Docs doc won't find them at present. Claude Docs does attribute every change to whoever made it, whether a person or Claude, but compliance logging is a separate matter and is a current limitation. In-doc activity of this kind isn't yet recorded in the Compliance API.